Nobody on a public library's two-person web team wants to track release numbers for the piece that builds slides for author events. They want the newest published one on each request.

On the Claude API, slides come from the PowerPoint Agent Skill, a pre-built Skill that creates and edits presentations. A Messages API request selects it with one entry in `container.skills`, the list of Skills Claude can use:

```python
{"type": "anthropic", "skill_id": "pptx", "version": "latest"}
```

In this Python dictionary, `version: "latest"` covers the team's wish, since it sets the Skill to the most recently published version. The `skill_id` value `pptx` is the PowerPoint Skill's identifier, and `type: "anthropic"` marks the Skill as Anthropic-managed.

The request also has to enable code execution in `tools`, for example with `{"type": "code_execution_20260521", "name": "code_execution"}`, and name a model that supports it, such as `claude-opus-5-6`.